**Q: What discovery metadata must my OAuth server publish so that a self-hosted Claude Managed Agents deployment can exchange its grants there?**

To accept workload authorization grants, the JWTs that the deployment signs and trades for MCP server access tokens, serve RFC 8414 or OpenID Connect metadata with no redirect. The metadata needs three things:

- The exact `issuer`.
- The JWT bearer grant type (RFC 7523) in `grant_types_supported`.
- A `token_endpoint` that uses `https` and has no query.

One more condition applies on internal networks: a token endpoint on a private address must share the host of your issuer URL. Either metadata format is acceptable as long as it meets these requirements.